**Turning off skills from built-in plugins, such as `/plugin-authoring`**

Skills delivered inside Claude Code's built-in plugins can be switched off by the same controls that handle bundled skills. That became true in Claude Code 2.1.359 (January 5, 2027), so a skill like `/plugin-authoring` may be missing after an update if either control is in use. The two controls are `CLAUDE_CODE_DISABLE_BUNDLED_SKILLS` and `disableBundledSkills`.